# How to turn on Claude Skills and add your first one

A skill is a packaged way of doing a task, such as a report format or an analysis framework, that Claude applies when the task comes up. Claude Skills are offered on the Free, Pro, Max, Ultra, Team and Enterprise plans. Having one of these plans is not enough, though. Skills run inside Claude's secure sandboxed computing environment, so the setting called Code execution and file creation has to be on as well.

**1. Check the setting for your plan.**

- On Free, Pro, Max or Ultra, open Settings > Capabilities and confirm that Code execution and file creation is enabled.
- On Team or Enterprise, an organization Owner manages it. The Owner controls both Code execution and file creation and Skills themselves in Organization settings > Plugins & skills, on the Policy tab.

**2. Add a ready-made skill.** Open Customize > Skills, go to Discover, and add one of the pre-built skills. This lets you begin without writing anything yourself.

**3. Describe a task.** Ask Claude for work in ordinary words. When your request references the skill's name or its description, Claude recognizes the match and loads the skill automatically. This works in regular chats and inside Projects.

Since matching depends on the name and description, read both when you add a skill from Discover. They show what kind of request will bring the skill into play.